# Pull request: route unscorable eval attempts to `errors.jsonl`

**Context.** Our Python runner for the Claude app's eval follows the `/claude-api build-eval` layout. Until now it wrote a zero-grade row to `results.jsonl` for any failure.

**Problem.** Resume skips every `(case, rep)` pair that already has a row, so those cases were never retried, and infrastructure faults lowered the model's score.

**Change 1: the sidecar.** API errors after retries, tool exceptions, wall-clock timeouts, grader crashes and served-model mismatches now append one line per failed attempt to `errors.jsonl`. The report displays this count per variant beside the case count.

```python
import json

def log_error(path, case, rep, failure_class, retries, model=None, usage=None):
    entry = {"case": case, "rep": rep,
             "failure_class": failure_class, "retries": retries}
    if model is not None:  # the call completed
        entry["model"], entry["usage"] = model, usage
    with open(path, "a") as f:
        f.write(json.dumps(entry) + "\n")
```

Each line holds the failure class and retry count (key names are ours), with `model` and `usage` added when the call finished.

**Change 2: the served model.** Result rows now take `model` from the API response instead of our config. Cost is derived from that field, so a swap is never priced at an outdated rate, and a swap that failed to apply shows up in the data.

```python
def check_model(requested, served, snapshots):
    if served != requested and served not in snapshots.get(requested, ()):
        raise RuntimeError(f"requested {requested}, served {served}")
```

`snapshots` lists only documented alias-to-snapshot resolutions. Any other difference, such as a provider fallback or capacity reroute, makes the comparison invalid and fails the attempt.

**Known limit.** A silent fallback may leave no trace in the response fields. Where the provider offers usage or billing records, we also compare aggregate usage against them.